When a financial firm improves a workflow, it helps to have one place from which to push the update. That is one of three benefits Anthropic attributes to having administrators provision Claude plugins instead of individuals installing them ad hoc. The other two are security controls that apply from the very first user and consistency between teams. The recommendation appears in the Claude adoption roadmap of the guide "Claude for the financial industry."